**Q: A colleague told me the commercial-legal plugin scores each contract issue twice, once for legal and once for the business side. Is that accurate?**

Your colleague is right. The `vendor-agreement-review` skill in Anthropic's commercial-legal plugin rates each deviation from the team playbook on two separate scales, which appear as two lines in every finding:

```markdown
**Legal risk:** 🔴 Critical | 🟠 High | 🟡 Medium | 🟢 Low
**Business friction:** 🔴 Blocks deals | 🟠 Slows deals | 🟡 Confuses customers | 🟢 Invisible
```

Legal risk runs from Critical down through High and Medium to Low. Business friction uses the same four colors with its own labels: Blocks deals, Slows deals, Confuses customers and Invisible.